Staff at a public aquarium ask an agent on Managed Agents about tank upkeep. Its custom lookup tool finds the right procedures but returns them as one unlabelled string, so titles and links blur into the text.

Search results give each procedure its own structure. The app returns `search_result` content blocks in a tool result, for example a `user.custom_tool_result` event, one block per procedure:

```json
{
  "type": "search_result",
  "source": "https://example.com/procedures/reef-tank",
  "title": "Reef Tank Weekly Checks",
  "content": [{ "type": "text", "text": "Test salinity every Monday morning." }],
  "citations": { "enabled": true }
}
```

The `source`, `title` and `content` fields are required, and `content` holds text only. In Managed Agents each block must also include `citations`, and `enabled` should be set to `true`. A tool result is the only accepted place, since `user.message` events can't carry these blocks. One limit remains: the resulting `agent.message` events don't include citations, even with the setting on.